While demoing the new upload filter, a developer at a sports equipment brand watches a colleague open a tagged launch plan, remove its tag, and upload it to Claude without trouble. He wonders whether he misconfigured something.

The behavior is inherent to label rules in Inference hooks file checks (beta, Claude Enterprise). A Microsoft Purview sensitivity label is only text in the file, and anyone who can edit the file can change or remove it. A rule on the AI security server that reads `file.sensitivity_labels.type` therefore catches mistakes, such as someone attaching the wrong deck. It doesn't stop a member who sets out to get around it.

His rule shouldn't allow a file only because no label was found. A `found` answer can come with an empty or incomplete `labels` list, and an empty list calls for the company's policy for unlabeled files.